# Three Teams, Three Constraints: Picking a Configuration on Claude Managed Agents

Each team below must search a very large codebase for defects. The evidence is Anthropic's internal defect-search benchmark (mean F1 and mean cost over ten runs), where an orchestrator at `high` effort delegated parts to subagents or one model worked alone. Claude Fable 5.2 ran before its release.

**Team A must stay under $100 USD per run and wants orchestration.** Only Claude Haiku 5.5 subagents fit: those configurations cost $47 to $88 and scored 0.677 to 0.716. Claude Sonnet 5.5 subagents scored 0.825 to 0.833 but cost $139 to $172. The spread between subagent models was much wider than the spread among orchestrators, so Team A gains more by arguing for a better subagent than for a better orchestrator.

**Team B runs Claude Sonnet 5.5 alone and can pay somewhat more.** Its baseline is 0.760 at $103. Placing Claude Opus 5.5 over Claude Sonnet 5.5 subagents gave 0.831 at $139, a gain of 7.1 points. That pairing was also 31% cheaper than Claude Opus 5.5 alone at `medium` and 0.4 points higher, though the 95% interval (1.1 lower to 1.9 higher) includes zero.

**Team C wants more defects found and has room to spend.** Claude Fable 5.2 alone at `medium` scored 0.877 for $378. That beat Claude Opus 5.5 alone by 5.0 points at `medium` (1.9 times the cost) and by 2.7 points at `high` (1.6 times). Team C should not expect that quality from Claude Fable 5.2 as an orchestrator. Over Claude Sonnet 5.5 subagents it scored 0.833 for $165, below its solo result at every effort level, even `low` (0.866, $357). It trailed solo `high` by 7.5 points while costing 71% less.